Seeing "Eligible" beside zero data retention could lead a developer to assume the same answer for HIPAA, and for Claude's automatic context summarization that assumption is wrong. The HIPAA answer is "Not eligible", and even the zero data retention answer comes with restrictions for Covered Models. This split belongs to threshold compaction, the Messages API beta that summarizes a conversation once its input tokens reach a trigger.